**Configuring thinking depends on the model**

A developer who wants to configure Claude's thinking through the Claude beta Messages API chooses among four forms: adaptive, between-tools, disabled and enabled. Both the accepted `type` values and the result of omitting the `thinking` parameter depend on the model being called. The four forms are `BetaThinkingConfigAdaptive`, `BetaThinkingConfigBetweenTools`, `BetaThinkingConfigDisabled` and `BetaThinkingConfigEnabled`, and the union that gathers them is named `BetaThinkingConfigParam`.